`terraform apply` runs once or twice depending on how a Slack channel leaves a Claude Tag configuration. It runs once to stop managing the channel, after `removed` blocks with `destroy = false` replace the channel resource and any Bundle attachment resources. It runs twice to remove the channel from Claude Tag, because `anthropic_beta_claude_tag_slack_channel` has deletion protection: one apply sets `deletion_protection = false`, and the next destroys the resource irreversibly. Both paths use Anthropic's provider and the Claude Tag API, in beta for Claude Enterprise organizations only.